# Reading the code: two requests and what happens between them

The Python SDK program below handles Claude's parallel tool calls (several tool requests in one response) by hand. It expects `ANTHROPIC_API_KEY` in the environment. `tools` defines `get_weather`, with a required `location` string, and `get_time`, with a required `timezone` string such as America/New_York. `lookup` is the application's own function.

```python
client = Anthropic()
messages = [{"role": "user",
             "content": "What's the weather in SF and NYC, and what time is it there?"}]

response = client.messages.create(
    model="claude-opus-5-6", max_tokens=1024, messages=messages, tools=tools
)
tool_uses = [block for block in response.content if block.type == "tool_use"]

tool_results = [
    {"type": "tool_result", "tool_use_id": tool_use.id,
     "content": lookup(tool_use.name, tool_use.input)}
    for tool_use in tool_uses
]
messages.extend([
    {"role": "assistant", "content": response.content},
    {"role": "user", "content": tool_results},
])
final_response = client.messages.create(
    model="claude-opus-5-6", max_tokens=1024, messages=messages, tools=tools
)
```

**The question** asks about two cities and two kinds of information. None of the lookups depends on another, so the request should lead `claude-opus-5-6` to call several tools at once.

**The filter** keeps only blocks whose type is `tool_use`. A list longer than one item, tested with `len(tool_uses) > 1`, shows that parallel calls happened.

**The results** draw on three fields of each call: `name` selects the function, `input` carries the arguments, and `id` is copied into `tool_use_id`.

**The history update** adds exactly two messages: Claude's turn as `response.content`, then one user message with every result. That message contains no text here. If it did, the text would have to follow all of the `tool_result` blocks. Results together in one message and no text ahead of them are the two formatting rules that keep parallelism working.

**The second request** repeats the first call's arguments with the longer history and returns the final answer.